Organizers of an online hackathon platform let three partner companies each bring their own plug-in code, which an agent executes on the organizers' infrastructure. None of it is vetted. The infrastructure lead has to choose how to divide the setup so one partner's workload stays away from the others.

The platform uses Claude Managed Agents (beta) with self-hosted sandboxes on Claude Models on Google Cloud (Anthropic managed). There, the right unit of separation is the Google Cloud project: create one for each untrusted workload, so three partners mean three projects. Three workspaces in a shared project would not work, because a worker's IAM role applies to all workspaces in its project.

Two related points hold on this platform. You write your own worker, which calls the Environments Work endpoints. Tool calls should also run where the worker's cloud credentials and the cloud metadata server are unreachable.